**Moving Safety Case review to your own team through the Admin API**

Under the Enterprise Frontier Safeguards (EFS) beta, your team reviews a workspace's Safety Cases, and Anthropic Human Review has to be switched off. An Admin API request that only attaches your customer-owned storage bucket to the workspace leaves that review on. The switch is a separate entry inside `inference_data_privacy` on the workspace update request, shown here in Python:

```python
"human_review": {"type": "disabled"},
```

Include this `human_review` entry alongside the bucket attach.